**Q: So I've been using my new plugin skill for a few days and it feels a bit rough, but I can't put my finger on what to fix. What do people usually change?**

Anthropic's plugin-dev plugin includes a skill-development skill that names five common improvements made when iterating on a Claude Code plugin skill. The first is to strengthen the trigger phrases in the description, meaning the phrases users would say that should activate the skill. The second is to move long sections out of SKILL.md, the skill's main file, and into references/. The remaining three are adding missing examples or scripts, clarifying ambiguous instructions, and adding edge case handling. The list belongs to Step 6 (Iterate) of the skill creation process.